To open a Python MCP (Model Context Protocol) server for interactive testing in a browser, there are two steps. First, make sure the project's Python environment is active, checking the README for how to activate it. Second, pass the server's file to the development command from the Python MCP SDK:

```bash
mcp dev mcp_server.py
```

Here `mcp_server.py` is the file that holds the server. The tool that this `mcp dev` command brings up is the MCP Inspector.